An engineering lead has one week for a prototype with several very different parts and wants a way to organize AI agents so that debugging stays manageable. Alexis Chapellier's process for Wrench Board, the electronics repair tool that took second place in Anthropic's Built with Opus 4.7 Claude Code hackathon, offers a worked example.

He prototyped it in Claude Design and separated the app's responsibilities into four: design, schematic ingestion, boardview and diagnostic agent. For each one he produced first a spec and then a plan. He executed the work in Claude Code's multi-agent mode, benchmarking at every step by running five or six agents in parallel during debugging, with one dedicated agent per domain. The lead can follow the same order: split the responsibilities, write the spec, write the plan, then assign an agent to each domain.